A product manager at a logistics company picked a mapping vendor last month after a long debate. Now a new engineer asks why, and nobody remembers the reasons or who approved it. The stakeholder-update skill in Anthropic's product-management plugin, from the knowledge-work-plugins repository, addresses this with Architecture Decision Records (ADRs), written records of important decisions kept for future reference. Vendor selection is one of the cases it lists for writing one.

The skill gives three tips that apply here. Write the ADR close to when the decision is made, not weeks later. Include who was involved and who made the final call. Document the context generously, because "future readers will not have today's context." The Context part of the record describes the situation that requires a decision and the forces at play.